**Integration guidance inside a Claude conversation**

Adding device intelligence to an application involves questions about setup, configuration and best practices. A developer can get guidance on all three while staying in the same conversation with Claude, for instance by starting with the suggested prompt "Help me implement Fingerprint to protect my site." Fingerprint describes this build-and-integrate use as one role of its connector in the Claude marketplace, the Fingerprint MCP Server.